A cheaper worker in Claude Managed Agents (beta) is a second agent, created on a smaller current-generation model, with a narrow `system` prompt and only the tools its job needs. It joins the coordinator's roster, the list of agents available for delegation, next to `{"type": "self"}`. In this Python `multiagent` value, `worker` is the agent created earlier with `client.beta.agents.create(...)`.

```python
multiagent={"type": "multiagent_20261001",
            "subagents": {"type": "enabled",
                          "predefined_agents": [worker.id, {"type": "self"}],
                          "inline_agents": {"type": "disabled"}},
            "workflows": {"type": "enabled", "predefined_agents": [worker.id],
                          "inline_agents": {"type": "disabled"}}}
```